**The small Voyage search demo makes sense to me. Where do I go for a fuller RAG setup with a vector database?**

The Claude Cookbooks embeddings guide points to its RAG cookbook, the notebook at `third_party/Pinecone/rag_using_pinecone.ipynb`. The guide recommends it to readers who want a detailed treatment of how to do RAG with embeddings, including vector databases. The embeddings guide's own example stays small: it embeds six documents with Voyage AI's `voyage-2` model and finds the best match for one query with NumPy. For finding the K nearest embedding vectors over a large corpus, the guide recommends using the capabilities built into most vector databases.